**Can IAM keep someone out of uploaded files and batch jobs in the Claude Console UI, or only at the API level?**

On Claude Platform on AWS, IAM reaches those Console pages too. **Files** and **Batches** read and write their data through the AWS gateway, the path where IAM actions for Claude Platform on AWS govern access.

The other Claude Console pages that work this way are **Skills**, **Sessions**, **Environments**, **Credential vaults**, **Memory stores**, and **Webhooks**. The **Encryption keys** section of the Data retention page goes through the gateway as well. Don't generalize to the whole Console, however: pages such as **Usage** and **Cost** skip the gateway and bypass IAM action checks.